Pre-fetching inputs up front can sometimes turn a multi-step tool loop into a single Claude API request. All the material the model would have fetched through tool calls is gathered first and sent at once. The reason to do so is that batch processing accepts only single-shot requests and offers no mid-batch tool loop. Flattening does not work for every loop.